The dm-writing skill belongs to the Saypage plugin in the Claude marketplace. It writes the messages and button labels of a Saypage comment-to-DM automation, the flow that sends an Instagram direct message to followers who comment a keyword. The listing names five pieces: the opening message, link message, follow request, email request and public reply. The skill also helps answer someone who wrote first.